Naming the statement behind each table and marking gaps openly lets a reader check an extraction against its document. Both appeared in the report on Apple's quarter ended December 31, 2022: net sales tables were followed by a line citing, for instance, the "Condensed Consolidated Statements of Operations (Unaudited)", and notes said that no filing or release date was explicitly given and that Q4 and full-year figures were absent. A Claude Haiku 5.5 sub-agent wrote that Q1 FY2023 report in the sample output of "Using Haiku as a sub-agent", a Claude Cookbook recipe from March 13, 2024.